A workflow that has an agent publish a tag, remove a finished branch, connect over SSH, or work through Git LFS won't run on a self-hosted Claude Managed Agents server. All four are unavailable to agents there. They are limits of the Git repository feature, which clones a repository into the session's sandbox so the agent can read code and push changes to allowed branches.